Three months after setting up an AI assistant for his department, a general counsel changes who signs off on outgoing letters. He looks for a settings screen and cannot find where the old rule is kept.

The IP Counsel Plugin in Anthropic's claude-for-legal repository stores it in a practice profile, written by the cold-start interview that runs on first use. The profile lives here:

```
~/.claude/plugins/config/claude-for-legal/ip-legal/CLAUDE.md
```

It is a plain-English document about the practice, and users edit it directly rather than changing a config file. It records the user's own enforcement posture, portfolio and approval matrix instead of a generic one. Every other skill in the plugin reads this document before doing anything, which is why it is the place to make his change. He opens `CLAUDE.md` and rewrites the passage on who approves.